**Q: New to all this. I already use Claude Code, so is there something in it that walks me through setting up Claude Managed Agents?**

A: Claude Code has a helper command for this. Type the following and it gives a guided setup for Claude Managed Agents:

```
/claude-api managed-agents-onboard
```

Claude Managed Agents is the hosted agent harness in which you define an agent (model, prompt and tools) and Anthropic runs the agent loop, the tool execution and a sandboxed Linux container server-side. The product is in beta and enabled by default for all API accounts. The helper is the `/claude-api` command followed by the argument `managed-agents-onboard`.